Does every request that bills a customer leave from your own back end? If the answer is yes, you can skip the separate credential for each customer in Claude Platform Linked billing (beta), and bill those customers as your operator service account. If some customer-billed calls to Claude come from code you don't fully control, such as a sandbox or a single-tenant deployment, the customer's own OAuth access token is the credential built for those calls.